**Briefing: user profiles and the `anthropic_workspaces` Terraform data source**

In the Anthropic Terraform provider, user profiles appear in three places of the `anthropic_workspaces` data source: an attribute, a filter and a condition on encryption keys.

*The attribute.* Each returned Workspace has a `user_profile_id`, the ID of the user profile attached to it, or null if it has none. Attachment has a consequence for traffic: every inference request through a Workspace that has a user profile must name that profile.

*The filter.* The optional argument `user_profile_ids`, a List of String, limits the result to Workspaces with one of the given profiles attached. Profile IDs look like `uprof_...`, and no more than 10 can be passed. Paging under this filter moves forward with `after_id`, because `before_id` isn't accepted. An empty list matches nothing.

When the Workspace IDs are already known, the `ids` argument is the other way to narrow the list. It is also a List of String that matches nothing when empty, but its limit is 100 IDs. IDs of Workspaces the caller can't list are dropped from the result. The `include_archived` and `include_default` settings, which govern archived Workspaces and the organization's default Workspace, still apply.

*The encryption condition.* A Workspace's `compartment_id` identifies its encryption compartment. The value is meant for an AWS KMS customer-managed encryption key (CMEK) that isn't bound to a user profile: referencing it in the KMS key-policy condition scopes such a key to that compartment. On GCP and Azure the key configuration does not need the value, since Anthropic enforces the compartment binding automatically.